**Q: I assumed the Python SDK's automatic compaction works equally well with every tool setup. Is there anything it doesn't suit?**

Yes. Automatic context compaction, where `tool_runner` in the Anthropic Python SDK swaps history for a summary once the `compaction_control` threshold is exceeded, fits some workloads better than others. The Claude Cookbook (November 2025) sorted them this way.

Works best with:
- Client-side tools, such as a customer service API
- Standard agentic workflows with regular tool use
- File operations, database queries and API calls

Poor fit:
- Server-side extended thinking
- Server-side web search tools

With server-side sampling loops such as web search, cache tokens accumulate across loops and can trigger compaction prematurely. An agent that reads files or queries a database through client-side tools is a good candidate.